**Why some employees must approve the token program**

A shipping company's help desk hears that some employees are asked to approve the program that fetches a token for company plugins, while colleagues with fully managed laptops never are. Andrei, the administrator, looks into the difference.

In Claude Desktop on 3P (third-party deployment), the `credentialHelper` field of an `allowedPluginMarketplaces` entry names an executable that prints an access token, and it is marked "Consent required". A value delivered by a bootstrap server, a server that returns configuration to the app, applies only after the user approves it, unless machine-scoped device management set that server's address. The `trustBootstrapDelivery` key overrides that default.

A value set in an MDM profile, the local configuration file or the Enterprise Admin Console needs no approval. Andrei can set the value in one of those places, or set the bootstrap address through machine-scoped device management.